The bar-prep-questions skill, part of the law-student plugin in Anthropic's claude-for-legal repository, sets out its view of how bar essays are graded: "Bar grading is about competence, not brilliance. A complete, organized, accurate answer passes. A brilliant but incomplete answer doesn't." This is the standard that the skill gives Claude alongside its criteria for grading a student's practice essay.